**How long do the credentials in a self-hosted Managed Agents install on Kubernetes last? I'm building our ops calendar.**

Put two lifetimes on it. In a self-hosted Claude Managed Agents deployment on Kubernetes, an environment key is valid for 365 days. That is the key that a process polling the server for work uses, such as the dispatcher, which gives each session its own sandbox pod. The dispatcher also has a certificate, and that one is valid for 825 days. Both have to be renewed before they expire. Because the two periods differ, schedule them as separate tasks instead of assuming that one yearly job covers both.